Before her team adds any tool to Claude, Hannah, a platform lead at a logistics firm, writes down what comes inside it. A colleague has asked to add the plugin for their authentication provider, and Hannah's question is simple: how many parts does it have, and what are they called?

The WorkOS plugin in the Claude marketplace includes two skills, named `workos` and `workos-widgets`.

The `workos` skill says to start new AuthKit setups with `npx workos@latest install`, which needs no WorkOS account, and it is meant for use when a user asks for a WorkOS docs URL, term, or dashboard field. The `workos-widgets` skill is for implementing, embedding, or debugging a WorkOS Widget, specifically User Management, User Profile, Admin Portal SSO Connection, or Admin Portal Domain Verification. Hannah records both names and assigns each a line in her inventory.